# Post-incident review: the upload that carried a filename (Claude Files API, Ruby)

**Summary.** A nightly Ruby job sends a supplier catalogue to the Claude Files API, which stores a file so that Messages API requests can refer to it by ID. After a tidy-up commit, the stored file no longer held the catalogue.

**What changed.** The commit removed a wrapper that looked redundant and left a bare string:

```ruby
file = client.files.upload(
  file: Anthropic::FilePart.new("catalogue.pdf", content_type: "application/pdf")
)
```

**Cause.** The Anthropic Ruby SDK never opens a plain `String` as a path. It uploads the string itself as the file's contents, so the job was sending the characters `catalogue.pdf` in place of the PDF.

**How the mistake travelled.** The next step built a content block whose `source` was `{ type: "file", file_id: file.id }`. That line was correct, since `file_id` is meant to be the `id` of the object that `client.files.upload` returns. The reference pointed faithfully at the wrong contents.

**Fix.** A location on disk has to be a `Pathname`, and the job loads that class from Ruby's standard library before uploading:

```ruby
require "pathname"

file = client.files.upload(
  file: Anthropic::FilePart.new(Pathname("catalogue.pdf"), content_type: "application/pdf")
)
```

`Anthropic::FilePart.new` receives the thing to upload in first position, and `content_type:` states its MIME type. The value `"application/pdf"` was right in both versions. Only the first argument differed.

**Follow-up actions.**

1. Reviewers check the class of the first argument to `Anthropic::FilePart.new`: `Pathname` for a file on disk, `String` only when the string is the content.
2. The `require "pathname"` line stays at the top of the job, with a comment explaining why the wrapper is needed.